**Q: New to this. What is a "promptable offering," and does having one stop us from applying for Enterprise Frontier Safeguards?**

A promptable offering is a product you built on Claude in which people outside your company prompt the model and receive open-ended responses. Both parts matter: the outside users do the prompting, and the responses are open-ended.

It doesn't stop you from applying. A company whose Claude-based product is used by outsiders can still submit an Enterprise Frontier Safeguards (EFS, in beta) application in the Verification Portal on Claude Platform, Claude Platform on AWS, or Claude Models on Google Cloud (Anthropic managed). The label affects coverage: the application includes your internal use, but it doesn't include a promptable offering.